**Q: I assumed Claude Tag could pull our BigQuery numbers in any Slack channel as soon as I mention it. Isn't that how it works?**

Mentioning `@Claude` isn't enough for warehouse metrics. The Slack channel has to have a data warehouse connection, such as BigQuery or Snowflake. That connection is required because it runs the queries behind each chart.

To see what a channel has, post:

```text
@Claude what can you access from this channel?
```

If the warehouse connection is missing, an admin can add it. One kind of chart works without it: Claude Tag can chart the channel's own message history, such as request volume by week, with no connection at all. Numbers that live in BigQuery still depend on the warehouse connection.